**A project that shows an old tag value or none**

Timing explains many surprising tag values in the Usage and Cost Analytics API's project tag reports, which are in beta. After a recent change to a project tag, a report may display the earlier value or nothing, so look again later. Usage that happened while a project had no value for the tag, for instance after an upgrade that didn't copy its tags, appears as a row with a project ID and no tag value. To see just the valueless rows, filter for usage with no value.